**Why would risk detection review fewer sessions than we have? I'd like to tell a normal shortfall from a real problem on our self-hosted Claude Managed Agents server.**

Two causes leave sessions out of a check: a session is too large, or the check reached a limit. Either can produce a count such as **Last checked 6 of 9 sessions** on the risk detection page.

Watch the trend as well. If the gap between total and reviewed sessions grows, the server might have lost access to the model. In that case, confirm that the server's inference credential can call `claude-haiku-5-5`. The page shows only the count, so search the server log for `call failed`, `no usable reply`, `session not reviewed`, and `session left out` to see which sessions were affected.